**Q: If I cut off long shell output, how will Claude know something is missing?**

Append a notice with the real line count. Truncating large bash tool output prevents token limit issues, and it's your application's job: the Claude API doesn't truncate tool results, and an oversized request is rejected. This Python helper does both the cut and the notice:

```python
def truncate_output(output, max_lines=100):
    lines = output.split("\n")
    if len(lines) > max_lines:
        truncated = "\n".join(lines[:max_lines])
        return f"{truncated}\n\n... Output truncated ({len(lines)} total lines) ..."
    return output
```

Output of up to `max_lines` lines, 100 by default, comes back unchanged. Anything longer is reduced to `lines[:max_lines]` plus the notice. A 640-line result, for example, becomes its first 100 lines followed by `... Output truncated (640 total lines) ...`.